Priya handles marketing for a company that sells accounting software. Her ads run on Instagram, LinkedIn and Google, and she wants actual figures from each one, along with a closer look at which search terms she is bidding on to little effect.

The AdWhispr Ads & Marketing Agent, a plugin in the Claude marketplace, connects to all three. Its listing says it connects the user's own accounts on Meta (Facebook and Instagram), Google, TikTok, X, ChatGPT Ads and LinkedIn. From those accounts it gives real spend, clicks and conversions. For Priya's question about search terms, the relevant feature is keyword-level diagnostics, which the listing names for Google Search specifically. Her Instagram ads come in through the Meta connection, since Meta covers both Facebook and Instagram.